**Q: We're two weeks from closing an acquisition and I keep getting asked what's holding it up. Anything in Claude for Legal for that, and for what comes after?**

Use `/corporate-legal:closing-checklist`, which shows what is blocking close along with the critical path. After the deal closes, `/corporate-legal:integration-management` serves as a post-closing integration tracker with consent tracking. Both are in the corporate-legal plugin of Anthropic's Claude for Legal. The same plugin has two governance commands: `/corporate-legal:written-consent` drafts a board or committee consent in house format, and `/corporate-legal:entity-compliance` tracks entity compliance across jurisdictions. A drafted consent still needs a lawyer's review before anyone relies on it.